**Q: My MCP client never cancelled anything, yet its notifications stopped coming. I thought the stream stays open until the client ends it?**

Client cancellation is only one of three ways that a `subscriptions/listen` subscription ends in the Model Context Protocol (MCP) specification version 2026-07-28. The server can also tear the subscription down, for example during shutdown. In that case it SHOULD send a successful response to the `subscriptions/listen` request and then close the stream. The third way is that the underlying transport closes, which covers an HTTP timeout, a TCP disconnect, or the exit of the stdio process.